Tomasz, a backend engineer at a logistics firm, wrote one long script to test his Claude prompt. It builds prompts, calls the model, scores answers and loops over examples in a single block, so every edit to the scoring risks breaking the loop.

The Claude Academy course "Claude with Amazon Bedrock" splits a prompt evaluation pipeline into three Python functions, each with one responsibility:

- `run_prompt(test_case)` merges one test case, a single task from the dataset, into the prompt template and returns Claude's output.
- `run_test_case(test_case)` calls `run_prompt`, grades the result, and returns the output, the test case and the score.
- `run_eval(dataset)` processes the whole dataset by calling `run_test_case` on each case and collecting the results in a list.

With this layout, Tomasz edits prompt wording in `run_prompt` and scoring in `run_test_case`, and the loop in `run_eval` stays untouched.